A brewery's tasting-note generator swaps its SPIRE-issued identity token for Claude API access, and the swap keeps failing with a `401`. The developer has added debug logging around the error, hoping for more than `authentication_error` and the message `Authentication failed`.

More logging won't reveal the cause, because this response to a failed Workload Identity Federation exchange is opaque. The deny reason appears in the Claude Console on the authentication history page, `https://platform.claude.com/keys/workload-identity?tab=history`, so that is where to look.

With SPIRE, one suspect stands out. SPIRE Server's `jwt_issuer` setting supplies the `iss` claim of each JWT-SVID (the workload's signed token). The most common SPIRE-side cause of a refused exchange is that `jwt_issuer` differs from the URL registered with Anthropic as the federation issuer. The developer should compare those two values and make them match.